**Reading the tags on a Claude project**

To find out which tags a project currently carries, a caller of the Claude API sends a `GET` request to the project's tags path, replacing `{claude_project_id}` with the ID of the project in question:

```
GET /v1/organizations/apps/projects/{claude_project_id}/tags
```

This read operation belongs to the beta part of the API, under organization, apps and projects. The Claude API reference names it Get Project Tags and describes it in one line: "Retrieve a project's tags."